**`{served_version_id}` in the content path can be swapped for an unserved version**

The path `GET /v1/organizations/plugins/{plugin_id}/versions/{served_version_id}/content` downloads a version's archive in the Claude Enterprise Plugins API, and another version's ID can take the place of `{served_version_id}`. A security job uses this for builds that members are not yet served. Because a plugin's `reach` and `content_scan` describe only the served version, the job lists the plugin's versions whenever `latest_version_id` differs from `served_version_id`. It then downloads each unserved version that meets one of its flagging tests.